# How to Gather Usage Examples Before Writing a Skill

The skill-creator guide, a reference file in the plugin-dev plugin of anthropics/claude-plugins-official, makes understanding concrete examples Step 1 of creating a skill. A skill here means a package of instructions and resources that extends Claude's capabilities. The procedure below follows the guide's own illustration, an image-editor skill.

1. **Check whether the step is needed.** Skip it only when the skill's usage patterns are already clearly understood. Working on an existing skill is not a reason by itself, because the step stays valuable there too.
2. **Choose where examples come from.** Use examples that the user supplies, or generate examples and validate them with user feedback.
3. **Ask about scope.** "What functionality should the image-editor skill support? Editing, rotating, anything else?"
4. **Ask for real uses.** "Can you give some examples of how this skill would be used?"
5. **Offer imagined requests and invite more.** "I can imagine users asking for things like 'Remove the red-eye from this image' or 'Rotate this image'. Are there other ways you imagine this skill being used?"
6. **Ask about triggers.** "What would a user say that should trigger this skill?"
7. **Pace the conversation.** The guide warns against putting too many questions in a single message, since that can overwhelm users. Begin with the most important questions and follow up as needed.
8. **Stop at the right point.** Conclude when there is a clear sense of the functionality that the skill should support.